**Q: My manager wants to know how we'd judge whether the Claude for Manufacturing variant-generation skill is paying off. I assumed it would be measured on something like mass saved per part. Is that right?**

No, mass saved is not one of the metrics it names. The `design-space-explore` skill lists two metrics for itself: configurations evaluated per program, and design cycle time. The first connects to the problem the skill describes, where modeling one design at a time by hand means evaluating three to five options and picking the best of a small set, whereas the skill generates many variants at once in Autodesk Fusion. Mass does appear in the skill's work, but as a property captured for each variant alongside volume and bounding box.